A range that was just deleted may keep admitting traffic for a while, and a range that was just added may not work at once. The delay can run up to 15 minutes, with certain Claude Enterprise connections needing more time. Responses with status 403 in an organization's applications are the sign to look for, and the fix for a forgotten address is to put it on the list. This lag applies to IP allowlist changes written with the Claude Admin API, a beta feature.